# Code review: a pull request that adds Claude Code configuration

The pull request adds these files:

```text
.mcp.json
.claude/settings.json
.claude/settings.local.json
.claude/output-styles/review.md
.claude/commands/deploy.md
```

**General.** Committing the `.claude/` directory is the right move for a git project, since most of its files are meant to be shared with the team. A few items need changes.

**`.claude/settings.local.json`: remove.** This file holds one person's settings for the project, in the same JSON format as `settings.json`, and personal files should stay out of commits. Claude Code gitignores it when it saves a setting to it.

**`.mcp.json`: split.** This file configures Model Context Protocol (MCP) servers, which give Claude access to external tools such as databases, APIs and browsers. It is for the project-scoped servers that the whole team uses. One entry here is described as the author's own server, and personal servers belong in `~/.claude.json`.

**`.claude/output-styles/review.md`: approved.** Each Markdown file in that directory defines an output style, a set of instructions that adjusts how Claude works, and committing it shares this review mode with everyone on the project. Please mention in the description that styles are read at startup in the terminal, so teammates must restart Claude Code after pulling it.

**`.claude/commands/deploy.md`: convert.** As written it works: a single-file command at that path runs as `/deploy`, invoked by a person or by Claude when the task matches. Because this command is new, write it as a skill, which can carry reference docs, templates or scripts alongside the prompt.